**A paused Claude response has a `container` field I've been ignoring. Does it matter when I continue?**

It matters if the turn created files. When the Claude Messages API returns `pause_turn` because a server-tool loop hit its iteration limit, the response may include a `container`, for example when the code execution tool ran. A continuation that leaves out the container's ID starts a new container, and files from earlier in the turn are lost. Pass the ID as the `container` parameter in the Python SDK:

```python
messages.append({"role": "assistant", "content": response.content})
container_id = response.container.id if response.container else None

response = client.messages.create(
    model="claude-opus-5-6",
    max_tokens=4096,
    messages=messages,
    tools=tools,
    container=container_id,
)
```